The extended output beta on Claude Platform allows a single-turn response of up to 300,000 output tokens. Typical uses are book-length drafts, technical documentation, exhaustive data extraction, large code scaffolds and long reasoning chains. It works only through the Message Batches API, the asynchronous interface for Messages requests, and only with a model for which the output limits table lists a batches ceiling. Claude Opus 5.5 can be used with it. On Claude Opus 5.6 and Claude Sonnet 5.6, requests above 128,000 output tokens fail.